**Why a Zoom Video SDK web app receives no commands**

When custom messages sent between session participants never reach a browser client, the order of setup calls is the thing to check. The code below fails because the listener is attached before the session is joined:

```javascript
client.on('command-channel-message', handler);  // WILL NOT RECEIVE MESSAGES
await client.join(topic, jwt, userName);
```

Skipping `getCommandClient()` after the join produces the same symptom. Both causes are listed under "Commands Not Received" in the command channel guide for Video SDK Web, part of the Zoom plugin in Anthropic's knowledge-work-plugins repository. The guide prescribes three steps: `client.join()` comes first, `client.getCommandClient()` second, and listener registration last.